To have a Claude Managed Agents agent begin reviewing an auth module without a second request, put the instruction into the session create call. One round trip then replaces the create-then-send pair. In the Python SDK's beta client, the instruction is a `user.message` event placed in the `initial_events` parameter, beside the IDs of an existing agent and environment:

```python
first_message = {
    "type": "user.message",
    "content": [{"type": "text", "text": "Review the auth module."}],
}
session = client.beta.sessions.create(
    agent=AGENT_ID,
    environment_id=ENVIRONMENT_ID,
    initial_events=[first_message],
)
```